**Taking a workspace off a telemetry destination's list**

Dropping a workspace from a telemetry destination's workspace list in the Claude API takes a `DELETE` request. The path is the same one that the `POST` operation Add a Telemetry Destination Workspace uses, and only the method differs:

```
DELETE /v1/organizations/telemetry_destinations/{destination_id}/workspaces/{workspace_id}
```

Each such request removes one workspace from the list. The beta organization operation that does this is named Remove a Telemetry Destination Workspace.